**Q: Apart from the EU, does Anthropic's product-legal plugin keep an eye on American rules about disclosing AI use? I'd love a couple of bill numbers to start from.**

The plugin's currency watch, `references/currency-watch.md` in the claude-for-legal repository, names two US state AI disclosure laws under AI transparency and synthetic content. Nebraska LB 525 concerns chatbot disclosure to minors, and California AB 2013 concerns training data disclosure. The file says "and others", so those two are not a complete list. On the federal side, it flags FTC guidance on AI-generated content and deceptive claims as something whose current state should be verified. These entries were last verified on 2026-05-10.